**A contractor needs the developer role now and must leave later**

Consider a contractor who is already a member of an Anthropic organization. At the start of a project they should hold the `developer` role, and at the end they should no longer belong to the organization at all. The Claude Admin API covers each moment with one Python SDK call (releases from August 26, 2026 on) that takes the member's `user_...` ID. The role change is `users.update()`:

```python
client.beta.organization.users.update("user_...", role="developer")
```

Ending the membership is `users.remove()`:

```python
client.beta.organization.users.remove("user_...")
```